**Side by side: similar platform names, identical Messages API status**

The Messages API is Claude Platform's interface for prompting a Claude model directly, and it is supported on seven platforms. Five of the seven belong to two families whose names are easy to confuse: three AWS offerings and two Google Cloud offerings. Microsoft Foundry and the Claude API itself account for the remaining two.

| Family | Platform name | Messages API status | Models |
| --- | --- | --- | --- |
| AWS | Amazon Bedrock | Available | All models |
| AWS | Amazon Bedrock (bedrock-runtime) | Available | All models |
| AWS | Claude Platform on AWS | Available | All models |
| Google Cloud | Claude Models on Google Cloud (Anthropic managed) | Available | All models |
| Google Cloud | Claude Models on Google Cloud (Google managed) | Available | All models |

Within the AWS family, two names begin with "Amazon Bedrock". The one marked bedrock-runtime has exactly the status of the unmarked one, so neither of them gives the Messages API a shorter model list. The third name, Claude Platform on AWS, is not a label for either Bedrock entry. Anthropic lists it as a platform of its own, and it also supports the Messages API for all models.

The Google Cloud family splits by the words in parentheses. One version of Claude Models on Google Cloud is Anthropic managed and the other is Google managed. A developer who uses either version finds the same listed support for the Messages API.

The table compares Messages API support only. It shows that the status and the model coverage match across these five platforms, and it makes no statement about other Claude Platform features.